**The `dump()` guard in run1-toml (row 13)**

The `dump()` guard was ruled "rulebook right", narrowly, in row 13 of the run1-toml difference report from Anthropic's code-migration-kit-with-claude-code. Two TypeScript ports of toml 0.10.2's encoder were compared:

```ts
if (!f.write)                       // Translation A, rulebook-guided
typeof sink?.write !== 'function'   // Translation B, scratch baseline
```

A also kept the original message, "You can only dump an object to a file descriptor", while B rewrote it. The report reasoned that messages belong to the observable parity surface and that B's stricter check rejects a truthy non-callable `write` that Python accepts. Amendment 8 asks to codify the exception mapping A improvised.